A site reliability engineer wants his log search to catch every case where the team's Claude Code session host refuses to launch. His filter matches only the word "fatal", and it missed yesterday's mistyped flag.

A runner in a Claude Code self-hosted environment (public beta on Team and Enterprise plans) that can't start prints a line saying why and then exits. That line has two forms. For most causes it contains `[runner:fatal]`. For some causes it begins with `error:` instead, including when the runner can't parse its flags, can't read the environment secret, or can't create or write to the base directory. In that form, the next line points to `--help`.

His search should therefore match both `[runner:fatal]` and lines that begin with `error:`. The mistyped flag fell into the second group.